# Interview questions for a self-hosted Claude Managed Agents operator

A platform team can put these to a candidate who will run the Kubernetes install. Each comes with what a strong answer contains.

**"Our sandboxes run with `egress.mode: closed`. How does the agent still get model responses?"**
The server makes the model calls and connects to MCP servers; the sandbox does neither. The mode restricts only the sandbox's own traffic, so both work in all three modes. A careful candidate adds that an agent can still send data through those channels.

**"You set one 2-minute read timeout on the ingress in front of `cma-server`. Are you done?"**
No. Two minutes is the correct default, but Git requests need 10 minutes on paths matching `^/cma-[a-z]+/git/`. The ingress must also leave responses unbuffered and must never cache one.

**"We are moving to a GKE Autopilot cluster. What changes in `cma-values.yaml`?"**
Autopilot clusters use Cloud DNS for GKE, so the file gains `gke: {dns: cloudDns}`. For a cluster with NodeLocal DNSCache, the value is `nodeLocalCache` together with `kubeDnsUpstreamIP`, which comes from:

```bash
kubectl -n kube-system get svc kube-dns-upstream -o jsonpath='{.spec.clusterIP}'
```

**"Show me that a command really ran in a sandbox pod."**
The candidate starts a session in the environment `default`, which the charts create, and not in the quickstart's `compose-sandbox`. They compare the hostname in the agent's reply with the output of `kubectl -n cma get pods`, where a matching pod is listed beside the dispatcher's.

**"The pod isn't in the list. Is the install broken?"**
Not necessarily. By default the pod goes away about 5 minutes after the agent's turn ends. Asking the agent to run `hostname` again is the next step.